**Q: Since client assertions are signed, I thought it was safe to give them a long expiry and reuse them. Is that a problem with Sign in with Claude?**

It is. A client assertion is the JWT that your identity provider issues so your back end can authenticate to `auth.claude.com`, and its signature doesn't stop a thief from using it. Anyone who intercepts one can use it until it expires, so a longer lifetime gives an attacker more time.

For signing in with Claude (beta), have your identity provider issue assertions with a short lifetime. They also need to stay within your issuer's maximum lifetime, which is 1 hour by default.